**`has_more` in List Message Batches**

`has_more` is a boolean field in the response of the Claude API's List Message Batches endpoint, `GET /v1/messages/batches`. It indicates whether there are more results in the requested page direction. The direction matters: for a request that pages with the `after_id` cursor, the flag describes results further after the page, and for a request that uses `before_id`, it describes results further before it.

```json
"has_more": true
```